**Getting the content of a plugin version in Rust**

The content of a specific organization plugin version sits at an endpoint ending in `/content`: `GET /v1/organizations/plugins/{plugin_id}/versions/{version}/content`. Anthropic's Rust SDK delivers the response of that request as a `ByteStream`. To make the request, a developer opens `client.organization().plugins().versions()`, passes a `VersionDownloadParams` value to the method named `download`, and awaits the result.